A computer vision researcher wants to run face detection on the picture from live Zoom sessions. She wonders whether the incoming data can go straight into her model.

It can't, according to the video example for Zoom RTMS (Realtime Media Streams) in the Zoom plugin for Claude, from Anthropic's knowledge-work-plugins repository. Frames arrive H.264-encoded as base64 data. The code converts the base64 into a buffer and then decodes the H.264 frame, which requires ffmpeg or similar. Only the decoded frame goes to AI processing such as face detection or emotion analysis.

```javascript
function processVideo(message) {
  const videoFrame = Buffer.from(message.data, 'base64');
  const decodedFrame = h264Decoder.decode(videoFrame);
  aiProcessor.analyzeFrame(decodedFrame, {
    width: message.width,
    height: message.height,
    timestamp: message.timestamp
  });
}
```

The message also carries `width`, `height` and `timestamp`, which the example passes to the analyzer with each frame.